Resumable Messages takes effect on requests that enable it, and it lets a developer resume a Claude turn after the response pauses. Streaming and non-streaming requests can both pause. The beta header is `resumption-2026-10-08`. Besides the Claude API, the beta runs on Amazon Bedrock (not in AWS GovCloud, and on bedrock-runtime only through InvokeModel, not Converse), Claude Platform on AWS, Claude Models on Google Cloud (Anthropic managed and Google managed) and Microsoft Foundry. Supported models include `claude-opus-4-8`, `claude-opus-5-6` and `claude-mythos-5-2`.